**Charting how much context was cleared**

A platform engineer named Tunde is building a dashboard for his company's coding assistant. He wants one chart for input tokens removed from conversations, one for tool calls dropped and one for reasoning turns dropped.

All three numbers appear in beta Messages API responses, inside `context_management.applied_edits`, the list of context management edits applied during a request. The fields depend on the entry's `type`. A `clear_tool_uses_20250919` entry gives `cleared_input_tokens`, the input tokens that the edit cleared, and `cleared_tool_uses`, the number of tool uses cleared. A `clear_thinking_20251015` entry gives `cleared_input_tokens` and `cleared_thinking_turns`, the number of thinking turns cleared.

Tunde adds up `cleared_input_tokens` across both kinds and reads each count from its own kind of entry. The values here are examples:

```json
"applied_edits": [
  {"type": "clear_tool_uses_20250919", "cleared_input_tokens": 4200, "cleared_tool_uses": 3},
  {"type": "clear_thinking_20251015", "cleared_input_tokens": 1500, "cleared_thinking_turns": 2}
]
```